**How a matter is identified at the top of its file (product-legal plugin)**

Four fields identify each client engagement, or matter, in Anthropic's claude-for-legal product-legal plugin: Slug, Opened (a YYYY-MM-DD date), Status (filled in as active) and Confidentiality (standard, heightened or clean-team). Above them sits the title "Matter: [Client] — [short description]", and above that a role-dependent work-product header, written in the template as this placeholder:

```markdown
[WORK-PRODUCT HEADER — per plugin config ## Outputs — differs by role; see `## Who's using this` in the practice-level CLAUDE.md]
```

This layout opens the `matter.md` template in the matter-workspace skill.